Each morning a freelance web developer opened his terminal, launched Claude Code and went to make coffee. He had several MCP servers configured, which are programs that connect to Claude through the open MCP standard, and the app held back until they had started. A quick question about a stylesheet had to wait behind servers that he did not need yet.

Updating Claude Code was the fix. In version 0.2.41, dated April 2, 2025, MCP server startup stopped blocking the app from starting up, so Claude Code no longer waited for the servers in order to launch. That release also added the `MCP_TIMEOUT` environment variable for configuring the MCP server startup timeout. Running `claude --version` showed him which version was installed, and therefore whether he had reached 0.2.41.